**Q: Is there a fixed cap on how much skill description text Claude Code takes in? I have lots of skills and worry about descriptions getting cut off.**

A: There is a limit, called the skill character budget, but Claude Code 2.1.32 (February 5, 2026) made it scale with the size of the context window. The release set the budget at 2% of context. As a result, users with larger context windows could see more skill descriptions without truncation. The budget remained a limit, only a proportional one, so the room for your descriptions depended on how large the context window was.